# Recovery procedure: what to do after Claude rejects an oversized image (Python, Pillow)

A pipeline that pre-sizes images can drift when a new image feed arrives or the model moves to another resolution tier. Image blocks that set `"transformations": { "oversized_image": "error" }` report this drift as a 400 `invalid_request_error` from the Messages API, where an unmarked image would be resized silently.

**1. Find the image.** For embedded base64 data, the message opens with a position such as `messages.0.content.0:`. Images given by URL or file ID are checked after their bytes are fetched, and their message has no position, so it does not say which one failed.

**2. Read the target.** The message gives the image's dimensions and the size it would be downsized to. That target preserves the aspect ratio and is the largest size all models named on the request accept. Two fixes are offered: scale to at most the target, or set `oversized_image` to `"downsize"`.

**3. Correct the sizing step.** Check the limits passed to Anthropic's reference helper:

```python
import math


def count_image_tokens(width, height):
    return math.ceil(width / 28) * math.ceil(height / 28)


def resized_size(width, height, max_edge=1568, max_tokens=1568):
    def fits(w, h):
        return (
            math.ceil(w / 28) * 28 <= max_edge
            and math.ceil(h / 28) * 28 <= max_edge
            and count_image_tokens(w, h) <= max_tokens
        )

    if fits(width, height):
        return (width, height)
    if height > width:
        resized_h, resized_w = resized_size(height, width, max_edge, max_tokens)
        return (resized_w, resized_h)
    aspect_ratio = width / height
    lo, hi = 1, width
    while lo + 1 < hi:
        mid = (lo + hi) // 2
        if fits(mid, max(round(mid / aspect_ratio), 1)):
            lo = mid
        else:
            hi = mid
    return (lo, max(round(lo / aspect_ratio), 1))
```

Standard-tier models need the defaults, 1568 and 1568. High-resolution-tier models need `max_edge=2576` and `max_tokens=4784`. Output equal to the input means the image already fits those limits.

**4. Resize and resend.** The helper calculates dimensions only, such as `(924, 1307)` for a 1075×1520 input at the defaults. With Pillow, `image.resize(resized_size(*image.size))` does the actual scaling.